**Zoom Meeting SDK network and server errors 5, 15, 5003, 5004, 103008 and 103037**

These six codes belong to the general network/server error table in the partner-built Zoom plugin's Windows Meeting SDK troubleshooting guide (v6.7.2.26830):

| Code | Meaning | Solution |
|---|---|---|
| 5 | Failed to create data connection | Check network connection |
| 15 | Failed to send create meeting command | Check HTTP request configuration |
| 5003 | No response from server in 30 seconds | Retry later |
| 5004 | DNS resolve failure | Check network adaptor |
| 103008 | Server is too busy | Retry later |
| 103037 | Too many pending requests | Reduce request frequency |